**A mentoring conversation about putting Claude ticket routing into production**

*New engineer:* I've been asked to have Claude sort incoming support tickets by intent. Where do I begin?

*Mentor:* Open the Claude Console at https://platform.claude.com/dashboard. You can start building the workflow there and evaluate it too. Keep Anthropic's classification recipe beside you, at https://platform.claude.com/cookbook/capabilities-classification-guide. It's part of the Claude cookbook, and it has further example code along with detailed guidance on evaluation.

*New engineer:* Suppose the classifier performs well. Is the job finished?

*Mentor:* Not yet. You'll have a routing script, and you must decide how it fits into the larger ticket routing system. That comes down to two options, push-based or pull-based.

*New engineer:* Which side does the pushing?

*Mentor:* The support ticket system does. Take Zendesk as an example. It sends a webhook event, which is a notification to an address you run, and that event triggers your code. Your routing service then classifies the intent of the ticket and routes it. Pull-based reverses the direction, and your code fetches tickets on a schedule.

*New engineer:* Can I pick whichever one I prefer?

*Mentor:* Preference comes second. The decision depends on the APIs that your support ticketing system offers, so find out what those are before you sketch an architecture. Push relies on the system sending webhook events, and pull relies on your code being able to request the latest tickets.

*New engineer:* So my week is the Console, the recipe, and then our ticketing system's API list.

*Mentor:* Yes, and bring that list to the push-or-pull discussion.